**`ANTHROPIC_DEFAULT_HAIKU_MODEL` and background tasks on Microsoft Foundry**

`ANTHROPIC_DEFAULT_HAIKU_MODEL` makes Claude Code run its background tasks on Haiku when it is connected to Microsoft Foundry. Background tasks, such as generating session titles, use the small/fast model, which is normally a Haiku-class model. On Foundry, Claude Code defaults that model to the primary model, because not every account has a Haiku deployment. Set the variable to a Haiku deployment that is available in your account, here one named after its model ID:

```bash
export ANTHROPIC_DEFAULT_HAIKU_MODEL='claude-haiku-4-5'
```